**A client declared tasks support on its first call to my MCP server. Can I remember that and return task handles on later calls that omit the declaration?**

No. SEP-2663 (created 2026-04-27), which defines the MCP Tasks extension, says a server MUST NOT return `CreateTaskResult` (the pollable task handle sent in place of a final result) to a client that left the extension capability off its request. Prior declarations do not count.

Check each incoming request for `io.modelcontextprotocol/tasks` in the client's per-request capabilities. If the first call carried it and the third does not, the third call cannot be answered with a task. This rule reflects the design as accepted in SEP-2663; consult the current MCP specification for the authoritative requirement.